Before rolling out a new tool, a legal operations manager wants to know how colleagues will be asked to describe where they practice, and whether anyone will be left without a fitting choice. In the corporate-legal plugin from Anthropic's anthropics/claude-for-legal repository, the setup skill `/corporate-legal:cold-start-interview` asks for a practice setting and offers five options:

- Solo / small firm (no hierarchy)
- Midsize / large firm
- In-house
- Government / legal aid / clinic
- "My practice doesn't fit any of these"

The choice matters because it feeds every skill's escalation framing and decides how the company profile and escalation questions branch. A colleague who picks the last option is invited to describe the practice in their own words, and the skill tells Claude to build the profile from that description.